While chasing an intermittent failure in a parking-garage occupancy tool, a developer finds two things getting in his way. The logs from the piece that relays requests to his MCP server are too sparse, and he is unsure how long it lets active requests finish when he restarts it.

Both are settings of the MCP tunnel proxy, which belongs to MCP tunnels on Claude Platform (research preview). `log_level` controls verbosity and accepts `debug`, `info`, `warn` or `error`; left unset, it is `info`. `shutdown_timeout` is how long the proxy waits for in-flight requests during graceful shutdown, and its default is `30s`.

He raises the detail and extends the wait:

```yaml
log_level: debug
shutdown_timeout: 60s
```

With Compose, these lines belong in `/etc/mcp-gateway/config.yaml`. With Helm, he sets them under `gateway.config.*`, which populates the rendered ConfigMap.